**Q: I'd like to track findings from the Claude Security plugin's attack surface analysis over time. Is `claudeSecurityPluginFindingId` stable enough to key on?**

Only as long as the finding stays on the same line. In the attack surface analysis of the Claude Security plugin for Claude Code, `claudeSecurityPluginFindingId` is a finding's id, and it changes when the finding's line moves. If an edit shifts the flagged code up or down in the file, the same finding will carry a different id in a later analysis. Any tracking that relies on that id alone would therefore lose the match once the line has moved.